The MCP client span is what the `traceparent` in a `tools/call` request references when the Claude API calls an MCP server. The API sends this W3C trace context value in `params._meta` of requests such as `tools/call`. A server that uses it can put its own OpenTelemetry spans under the API's spans. Servers attached through the Messages API's MCP connector qualify, as do those attached through the Managed Agents MCP connector.